**Q: I'm new to the Model Context Protocol. Is there anything that formally set out how the project is run and how the protocol gets changed?**

Yes, SEP-932, created on 2025-07-08, did that. It established the formal governance model for the Model Context Protocol (MCP) project and defined three things: the organizational structure, the decision-making processes and the contribution guidelines. The structure it introduced was hierarchical, with clear roles and responsibilities.

For changes to the protocol itself, the same proposal introduced the Specification Enhancement Proposal process, abbreviated SEP, as the way to manage them. SEP-932 has Final status and is kept as a historical record, so later changes don't appear in it. The current specification and its changelog are authoritative for protocol requirements.